# Troubleshooting: Claude keeps repository access after a Claude Tag Bundle change

These entries apply to the Claude Tag API (beta, Claude Enterprise organizations only). A Claude Tag Bundle gives Claude GitHub access where it is attached in Slack, through a write list (`repositories`) and a read-only list (`read_only_repositories`).

## Claude still writes to a repository that I made read-only

Read-only status in one Bundle doesn't override other Bundles. In any channel where another Bundle grants write access, Claude can still write to that repository. Look at which other Bundles apply in the channel and what their write lists contain.

## I removed a repository, but access remains

Removal means sending the repository's list without it, or sending an empty list to clear every entry. Some access can outlast that change, such as access through another Bundle. Check for it before you remove the repository.

## The repository has no entry of its own to delete

It may be covered by an `owner/*` entry. `acme-labs/*`, for example, takes in every repository that Claude's GitHub App reaches in that GitHub organization, including ones it reaches later. To drop a single repository, replace the `owner/*` entry with the names of the repositories to keep. After that, the list no longer covers repositories that the App reaches in the future.

## My organization can't replace the `owner/*` entry

Naming the repositories to keep counts as adding them, even though the `owner/*` entry already covered them. Organizations with restricted changes can't add repositories, so this replacement isn't available to them.